Admin API setup of a company's own bucket for Enterprise Frontier Safeguards (EFS) on Claude Platform follows the customer-owned storage steps with three specifics. The credential comes from "Authenticate your requests", not from the one used for onboarding calls. The bucket is registered with no user profile ID. If the company uses a customer-managed key, it creates and validates the key but stops before the attach step.